Partial responses, meaning the incomplete content left behind by an interrupted stream, are something every application streaming from the Claude API should plan for. A stream delivers the reply in increments, so a break partway through leaves only the increments that had arrived by then. The application cannot take it for granted that what it accumulated is the whole reply, and its streaming code should handle the case where it is not.